**Q: If an agent starts acting strangely, can the system cut it off on its own? And does Anthropic prescribe one standard reaction that everyone should use?**

It can cut the agent off, but no single reaction is prescribed. Anthropic's Zero Trust for AI agents guide says that when behavior baselines and anomaly detection are combined with automated response, an agent that deviates from established behavior patterns can trigger automatic privilege reduction or a full shutdown before it causes damage. The guide leaves the choice of response to you, with three conditions: it should be defined by your organization, appropriate for the risk, and designed for minimal operational impact.